# How to create a federation rule with the Claude API

A federation rule lets an external OIDC identity exchange its verified JWT for an OAuth access token. These steps create one.

1. Obtain an OAuth access token with the `org:admin` scope, either by running `ant auth login --scope org:admin` or from a workload identity federation rule. An Admin API key will not work on this endpoint.
2. Confirm that the federation issuer and the target service account already exist in your organization. Invalid references produce a 400 error, and the workspace reference is validated too.
3. Pick a `name`: a slug of 1 to 255 lowercase letters, digits and hyphens. Reusing a name within the organization returns 409.
4. Choose `oauth_scope`, the space-separated scopes granted on minted tokens. An OAuth token can set `workspace:developer` or `workspace:inference`. Other scopes, such as `org:admin`, may need a Console session.
5. Send the request, with the token from step 1 in `$OAUTH_TOKEN`.

```bash
curl https://api.anthropic.com/v1/organizations/federation_rules \
    -H 'Content-Type: application/json' \
    -H 'anthropic-version: 2026-10-21' \
    -H "Authorization: Bearer $OAUTH_TOKEN" \
    -d '{
          "issuer_id": "fdis_01SDCCSbTxrXDpWc1phhtcfK",
          "match": {
            "subject_prefix": "repo:my-org/my-repo:ref:refs/heads/main"
          },
          "name": "prod-deploy-pipeline",
          "oauth_scope": "workspace:developer",
          "target": {
            "service_account_id": "svac_01SDCCSbTxrXDpWc1phhtcfK",
            "type": "service_account"
          },
          "workspace_id": "wrkspc_01AbCdEfGhJkLmNpQrStUvWx"
        }'
```

This body holds the required fields: `issuer_id`, `match`, `name`, `oauth_scope` and `target`, plus `workspace_id`, which can be dropped only when `applies_to_all_workspaces` is true. The optional fields are `applies_to_all_workspaces`, `attributes`, `token_lifetime_seconds` and `description`, the last being free text of up to 2000 characters.